Where should a retrieved knowledge-base article go in a Claude Messages API request that also injects operator instructions mid-conversation? Not in the `role: "system"` entry, since content there is treated as coming from the operator on the select models that support mid-conversation system messages. The application's own instruction goes in the system message, Anthropic's advice on mitigating jailbreaks and prompt injections continues to apply, and the article is delivered like any other tool output or web content: inside a `tool_result` block.